The board of a small animal shelter approved $150 a month for a tool that writes adoption profiles with the Claude API. Its volunteer developer built a nightly script that totals costs and switches the tool off near that figure, but the script failed silently once.

Claude Platform lets an organization set its own monthly spend limit, a ceiling below the cap of its usage tier, to control costs. The shelter is on the Start tier, whose cap is $500 USD, so $150 is allowed. To set it:

1. Open Spend limits in the Claude Console at `platform.claude.com/spending/spend-limits`.
2. Next to **Monthly spend limit**, click **Adjust limit** or **Set limit**.
3. Enter the new value.

The value cannot be higher than the current tier's cap, so a Start-tier organization could not enter $800 here.